**Charging Claude API usage to a customer's organization**

An app that calls the Claude API at a customer's direction can have those calls billed to the customer's own Claude organization. Claude Platform OAuth (beta) supports this through a connection, and the scope that requests such a connection is `billing:attribution`. The app may send that scope by itself, or add `offline_access` beside it. An integration that still asks for the similarly named `org:billing_attribution` is using a deprecated scope and should request `billing:attribution` instead.